Section, an AI workforce transformation company, uses multiple AI models, but Anthropic's case study says it consistently turns to Claude as its strategic thought partner. COO Taylor Malmsheimer gave a personal comparison, without naming model versions: "When I upload a document to ChatGPT versus Claude, Claude feels more true to how a business person would respond."